**Why an older Managed Agents coordinator never starts a workflow run**

If an agent in Claude Managed Agents (beta) hands tasks to a fixed list of helpers but has no way to launch a workflow run (many agents working in phases in the background), look at the type in its `multiagent` block. Dynamic workflows require `multiagent_20261001`. An agent limited to its listed helpers and unable to start runs may still be on the earlier form, `{"type": "coordinator", "agents": [...]}`, and has to be moved to the newer type to gain them.